`bootstrapHeaders` and `bootstrapHeadersHelper`, the static and script-generated request headers for the bootstrap config fetch, can act as the only authentication in Claude Desktop on third-party (3P) deployments. The condition is that `bootstrapOidc`, the key describing the organization's OpenID Connect identity provider, is unset. In that case the app considers the headers sufficient and requires no per-user sign-in to fetch the bootstrap config. If a per-user sign-in does run as well, the token from that sign-in takes priority over the helper's value for the `Authorization` header.